A matcher in a Claude Code hook filters which tools trigger the hook, and its pattern can include arguments for finer control. Anthropic's example for PermissionRequest, the event that fires before a permission dialog appears, uses the matcher `Bash(npm test*)` with a validation script. It auto-approves any Bash command that starts with `npm test`.

```json
{
  "hooks": {
    "PermissionRequest": [
      {
        "matcher": "Bash(npm test*)",
        "hooks": [
          {
            "type": "command",
            "command": "/path/to/validate-test-command.sh"
          }
        ]
      }
    ]
  }
}
```